A credit union's operations manager is moving a monthly batch job off COBOL. Her contractor reports hundreds of passing tests, and she asks whether that settles it.

A trial of the code-modernization plugin for Claude Code suggests caution. On AWS CardDemo (COBOL, CICS, JCL), the plugin produced 35 rules (8 critical) and a five-phase plan, then rewrote the monthly interest job in Java 21, with 213 tests at the end. Five independent checks in a row compared it with the real COBOL program, built locally, on inputs written after the fact. Each found something the tests had missed, including a blank field that halted the job, a non-numeric account key and a negative zero. The last check tried fifteen more inputs with malformed records and found seven more differences, so the run ended NOT PROVEN, the verdict given when nothing ran, something differs or a test fails.